Claude Opus 4.5 and Claude Haiku 4.5 are older Claude models with tighter token limits than newer ones. Both have a context window of 200K tokens and a maximum output of 64K tokens, whereas newer models such as Claude Opus 4.6 and Claude Haiku 5.5 offer 1M and 128K. Claude Opus 4.5 has a base price of $5 per million input tokens and $25 per million output tokens. Claude Haiku 4.5 costs $1 and $5.